**Q: I'm briefing our executives at a biotech. My understanding is that Anthropic's life sciences AI guide wants leaders to hear about the downsides too, not just the upside. Is that right?**

That's right. Anthropic's Enterprise AI Transformation Guide for Life Sciences says leaders need to understand both sides. On the opportunity side, it cites productivity gains of 20 to 30 percent and large reductions in documentation time. On the challenge side, it names four things: upfront investment, regulatory complexity, data integration hurdles, and the need to keep scientific judgment at the center of every result. A briefing that follows the guide would present the productivity figure together with all four challenges.